**Why did the privilege log skill ask me where my documents came from before doing anything?**

The privilege-log-review skill in Anthropic's claude-for-legal litigation-legal plugin instructs Claude to check for use restrictions before working with a set of litigation documents. The opening question is: "Were any of these documents obtained through disclosure or discovery in legal proceedings?" If you answer yes, Claude seeks confirmation that one of three things holds: the use is within the proceedings where the documents were disclosed, you have permission or consent, or the documents are now public. Without that confirmation, the skill has Claude raise this flag: "⚠️ Disclosed documents may have use restrictions. Confirm this use is permitted before proceeding."